A real-estate listing writer onboards a brokerage, and linking fails with `user_profile_already_linked`. The description begins `This organization already has an active connection`.

Under Claude Platform OAuth linked billing (beta, Claude API), this means the selected Claude organization is already tied to another of the app's user profiles. The developer opens the User profiles page at https://platform.claude.com/customers/user-profiles, looks for another profile of this brokerage that shows as **Linked**, and confirms with the brokerage that the linked organization is theirs.

If such a profile exists, there are two options: bill the brokerage through it, or unlink it and send the customer to approve again with the profile that was refused.

If none of the brokerage's profiles is linked, the person might have selected an organization belonging to another of the app's customers. The developer sends them to approve again and asks them to check which organization they select.